# Decision Guide: Posting a Review with review-pr

The final steps of the `review-pr` slash command in the anthropics/claude-cookbooks repository govern how Claude publishes a pull request (PR) review. Four questions settle what happens.

**Has the user agreed to post?** Claude must first use the AskUserQuestion tool to learn whether the review should go to GitHub and which action to take. Posting happens only on the user's confirmation.

**Which flag applies?** The command template, in which `$ARGUMENTS` is the PR number or URL, offers three alternatives:

```
gh pr review $ARGUMENTS --body "YOUR_REVIEW_BODY" --approve|--request-changes|--comment
```

One flag is used, determined by the user's answer:

- APPROVE calls for `--approve`.
- REQUEST_CHANGES calls for `--request-changes`.
- COMMENT only calls for `--comment`.

**What should be folded away in the body?** To reduce noise, the Detailed Review, which is the full review content, goes inside a collapsible `<details>` tag. In the posting template, the Actionable Feedback checklist also sits in a `<details>` block, labeled by a `<summary>` line. The Recommendation and the Summary remain outside these blocks and stay visible.

**What if nothing is printed afterward?** No second attempt should follow. The `review-pr` file marks this point as important: "The `gh pr review` command produces no output on success." Claude is therefore told to run it only once and to treat the lack of output as a sign that posting succeeded.